A project coordinator at an architecture studio keeps drawings, meeting notes and client letters in a shared online space, and she spends part of every morning clicking through folders. She wonders whether she could simply ask Claude to find, read and send these documents for her. If her studio stores its files in Voltn, a European file sharing and collaboration platform, there is a connector for this in the Claude marketplace. According to its listing, the Voltn connector gives Claude secure access to a user's Voltn space, so the user can search, read, organize and share documents in natural language. The listing adds that this happens with each user's own permissions and with a full audit trail, meaning a record of the actions taken. She adds it from the listing's "Add to Claude" button.